**Q: Where do diligence findings go after extraction in the claude-for-legal corporate-legal plugin?**

The diligence-issue-extraction skill passes its results to three other skills in Anthropic's corporate-legal plugin, each taking a different part. Aggregated findings go to deal-team-summary, where they feed the deal team brief. Contract-level extractions go to material-contract-schedule, which uses them for the disclosure schedule. Any finding that implies a discrete action before closing goes to closing-checklist and becomes a checklist item there. A change-of-control consent from a counterparty is one example of a finding that takes the closing-checklist route.